A vendor of warehouse planning software deploys a dedicated instance for every client. Clients link their organizations to the vendor's app and are billed for the Claude requests their instance makes. The developer has been copying one shared credential into all the instances, with home-made checks so that each instance acts only for its own client.

Linked billing, part of the Claude Platform OAuth beta, supports using a separate credential for each customer. With this approach, a credential is limited to one customer. It is meant for single-tenant products, where each customer has a deployment of its own, and for sandboxes. The vendor's setup is the single-tenant case, so the developer can give each client's instance a credential limited to that client in place of the shared one.